# Migration Note: Retiring `organization_id` from a Compliance API Chat Importer

**Change.** Our Python importer for the Claude Compliance API will read `organization_uuid` from chat and project records in place of `organization_id`, which is deprecated on those two record types.

**Why this field.** The canonical identifier of an organization is the `uuid` returned by List organizations (`GET /v1/compliance/organizations`). Activity Feed, chat, project, and session records repeat that bare value as `organization_uuid`, so the two fields join directly. The `{org_uuid}` path parameter on per-organization endpoints takes the same value.

```python
# Before
org_key = chat["organization_id"]      # org_-prefixed, deprecated on chats

# After
org_key = chat["organization_uuid"]    # equals the List organizations uuid
```

**What stays as it is.** The module that reads the effective-settings endpoint keeps using `organization_id`. That endpoint reports the data-privacy, security, and capability settings actually in force for one organization, as a complement to the directory listings. Its `organization_id` holds a bare UUID, unlike the `org_`-prefixed value under the same name on Activity Feed, chat, and project records.

```python
settings_key = settings["organization_id"]  # bare UUID, matches org_key
```

**Effect on queries.** No filter breaks. `organization_ids[]` on the Activity Feed, on chats and messages, and on the remote session list accepts either the bare `uuid` or the `org_`-prefixed form. Person filters are also untouched: `actor_ids[]` on the Activity Feed and `user_ids[]` on chats and messages and remote sessions still take `user_...` IDs from List organization users.

**Caution.** Most other Anthropic APIs identify organizations by the `org_`-prefixed form, so code that calls them may still need that value.